**Q: I always have a few kids who finish early, and I like to close with a reflection. Does the k12-lesson-differentiation skill plan for either?**

Both have a place in the `shared` block of `differentiation.json`, the content file that Anthropic's k12-lesson-differentiation skill has Claude write before making the teacher plan and tier worksheets. The key `anchor_activity` holds the early-finisher task. It is written in student-facing second person, addressing the student as "you", and it gives directions only, with no rationale for why the task exists. The key `reflect_prompt` holds the closing reflective question.